**The first draft of my offer package from Claude Cowork was fine but didn't sound like us, and I wasn't sure what to double-check. Any fixes?**

Two habits address those two problems. For voice, drop an example you like into the working folder, and Claude matches your structure and voice. For review, add this line to your prompt:

```
flag anything you're not confident about
```

Claude Cowork then points out its uncertain spots, so you know where to look first when you review the draft. You can use both at once: place the example beside your offer template and candidate summary, then append the flagging request to the prompt that asks for the email, filled offer, and deck.